Filling an open position calls for a posting that advertises the job, a guide for the interviews and a rubric for screening candidates. Claude can draft all three in Claude Cowork. Together, the job post, interview guide and screening rubric are called the hiring packet in the Claude Academy tutorial "Hire and onboard a new team member with Claude", where the open role is a development associate.